**Letting an agent ship code: the CI/CD play in the AI-native SDLC playbook**

Anthropic's "AI-native SDLC playbook", written by Louis Claxton and dated August 21, 2026, places a play called CI/CD integration and deployment in Stage 5: Deploy. The play has four parts: run Claude Code non-interactively inside the pipeline, sandbox the execution so that long-running agents run safely, expose deployment through MCP integrations, and rehearse rollback paths before the agent ever needs them. In a traditional pipeline, by the playbook's account, deterministic scripts do the work and anything that needs judgment waits for a person, such as triaging a flaky test, writing the changelog or working out why the build broke.

Deployment reaches the agent as a set of MCP tools. Deploy, status and rollback each become a tool scoped per environment, which makes the agent's deployment powers an allowlist rather than a shell script with credentials.

How freely the agent acts depends on where it is deploying. It deploys freely in development. In production it prepares the release, the release manager authorizes it, and a hook enforces the gate. A hook is a script that runs before Claude acts and can allow, ask or block. Staging sits somewhere between the two.

One principle governs the play: the agent may act up to the production gate and cannot pass it. Three controls enforce it. Branch protection turns whatever the agent writes into a PR with no direct path to main. The production deploy hook blocks the release until a named release manager authorizes it. Per-environment permission tiers set how much the agent may do on the way to the gate. Because each non-interactive run acts under the agent's own identity, the pipeline log separates the agent's actions from those of the engineer who triggered the run.